**The launch-your-agent skill: purpose and starting point**

launch-your-agent is a Claude Code skill published in Anthropic's GitHub repository anthropics/launch-your-agent. It helps a technical founder build an agent on Claude Managed Agents (CMA). The agent can be an internal worker, a piece of the founder's product or a customer-facing agent, and it can be recurring or one-off. The work runs through an interview, a build kit, a launch, an eval and iteration, and it ends in a scheduled deployment when the agent should run on a clock.

According to the repository's CLAUDE.md, the skill is general-purpose and is not a workshop. It has no clock or "hour" framing and does not require a "recurring task". Its spine is an iterative lens: scope a first version (v0), launch and grade it, then layer upgrades as v1 and v2 through a planning file called NEXT-DIRECTIONS.

The intended user is a self-directed technical founder working inside Claude Code. The skill shows this person the machinery, meaning the curl and `ant` commands, and does not hide it.

Every build begins from the same starting point:

| Element | Starting choice |
|---|---|
| Agents | One |
| Model | Opus-class, or Sonnet when speed or cost matters more for the use case |
| Tools | Full toolset |
| Environment | Cloud |
| Kickoff | An Outcome, sent as `user.define_outcome` with max_iterations 3 |
| Output | Drafts only |

This starting point does not cap v0. A CMA primitive such as a connector, memory, a custom tool or skill, or a schedule goes into v0 if the core job needs it and it can be wired now. Everything else is laid out as numbered v1/v2 increments.